**We have almost no budget, so I'm grading the tone of our Claude-written onboarding emails by checking that the word "welcome" appears. Good enough?**

No. Tone is a property that needs judgment, and a contains-substring check can't assess it. An email can include "welcome" and still read as cold, while a warm one may never use the word. The scores would be cheap, but they would describe phrasing instead of what you want to know.

This is a recognized pitfall in grading a Claude app eval: reaching for a programmatic check because of its price. Cost should only decide between graders that actually measure the right thing. For free-form prose like these emails, use a judge. Save programmatic checks for constrained outputs, such as a label from a fixed set or JSON validated against a schema.